**Review comments on a draft shortlist of Claude Compliance API vendors**

A colleague drafted one-line summaries of integrations for a Claude Enterprise organization. The Claude Compliance API is the interface these vendors use to read Claude activity. Each draft line is followed by the reviewer's correction.

> "Nightfall AI blocks sensitive uploads to Claude."

Incorrect. Nightfall's integration is monitor-only. It detects PII, PHI, PCI, secrets, and source code in Claude Enterprise chats and file uploads, then produces admin alerts, end-user notifications, and an audit trail in the workflow shared with other SaaS connectors.

> "Onyx Security is a chat viewer."

Too narrow. Onyx is an AI control plane that observes, secures, and governs agents across SaaS, cloud, endpoint, and code. Extending its guardrails and audit trail to Claude deployments lets teams monitor usage, enforce policies, prevent data exfiltration, and meet compliance requirements.

> "Mimecast needs a separate console for Claude."

The opposite holds. Mimecast's Governance, Compliance & Insights (GCI) platform requires no new interfaces or workflows, because Claude Enterprise conversations join the governance and compliance experience already used for email and collaboration data.

> "Mint Security applies one standard policy set."

Revise this. Mint delivers contextual runtime security for AI agents, and the visibility, context, and policy controls that it applies to teams' Claude use are organization-specific.

> "Opsin finds AI risk."

Add specifics. Opsin's AI risk and agent governance for Claude Enterprise surfaces three things within 24 hours: data oversharing, risky user behavior, and agent sprawl. A context graph connecting identity, data, and model supports root-cause remediation.